**The Scribe Transcription Pipeline use case in the Zoom plugin for Claude**

The GitHub repository anthropics/knowledge-work-plugins contains a partner-built Zoom plugin, a Claude plugin for planning, building and debugging Zoom integrations. One of its use-case documents, Scribe Transcription Pipeline, covers transcription with Zoom AI Services Scribe and states two conditions for choosing that service. The input must already be a file or a storage object, and the desired output must be a transcript JSON payload or transcript files.

The use case organizes the work as a skill chain, meaning a list of the plugin's skills with a role assigned to each. At the head of the chain is the `scribe` skill, marked as primary. Two further skills are optional: `rest-api` serves as a storage or download source, and `webhooks` supplies webhook hardening.

Zoom recording re-transcription, one of the typical variants that the use case describes, shows how a download source fits ahead of Scribe. In this variant the Zoom REST API is used to download or export recording files. Those files are then fed into Scribe so that they are transcribed with one's own transcript settings. The REST API step produces the files, which satisfies the use case's condition that Scribe's input already be a file or storage object, and Scribe produces the transcript from them.